"What order do these go in?" asks a new hire at a restaurant reservation service, handed half-finished functions for checking Anthropic's access records. The Access Transparency transparency log (beta, read through the Compliance API) defines a complete run as eight ordered steps. A checkpoint is the log's signed commitment to all entries so far.

1. Fetch the verifier key set and filter it against the Published key fingerprints table.
2. Establish the latest checkpoint.
3. Check the checkpoint's origin line, the string identifying your organization's log.
4. Verify its signatures.
5. Prove the log is append-only.
6. Prove each event is included.
7. Re-check events seen before.
8. Save the verified checkpoint and a record of each verified event.

What step 8 stores is your evidence, and the next run starts from it.